**How does a loop over Compliance API remote sessions know when to finish? Is it `has_more`, same as activities?**

Not for sessions. The session endpoints, both local and remote, return `next_page` and leave `has_more` out entirely. Pass `next_page` back as the `page` parameter, and end the loop when `next_page` is `null`.

They are the exception in the Compliance API. The other paginated endpoints do return `has_more`, whether they use cursors (`after_id` and `before_id`, as activities and chats do) or page tokens (`page`, as users and groups do). If your paging code is shared, give the session endpoints their own stop check.